With an empty folder open, a university lab technician named Wen wants to let an assistant query her instrument booking system. Her first question is which packages to pull in, and whether she needs a web framework at all.

Anthropic's mcp-builder skill gives three install commands for a server built on v2 of the MCP (Model Context Protocol) TypeScript SDK:

```bash
npm install @modelcontextprotocol/server zod
npm install @modelcontextprotocol/express @modelcontextprotocol/node express   # Streamable HTTP only
npm install -D @modelcontextprotocol/client typescript tsx @types/node @types/express
```

The first line installs the server package and the Zod schema library. The second line is needed only when the server uses the Streamable HTTP transport, so Wen can skip it if hers runs over stdio (standard input and output). The third line, with the `-D` flag, adds the development dependencies, among them the client package, TypeScript and `tsx`.